**How do I run the Claude Enterprise MCP tunnel stack from our own registry?**

*Our cluster pulls from an internal registry. Can I just mirror the tunnel images and go?*

You can, in three steps, and the order matters. First, verify the release at its public addresses, before anything is copied. Second, copy the release by digest, using a tool that preserves the digest, such as `crane copy`. Third, point your deployment (Helm or Docker Compose) at the copies in your registry.

Mirroring is also a recurring job. Before each upgrade of the MCP tunnel stack, copy the new release's images into the private registry.